skill-creator is a plugin kept in the `plugins/skill-creator` folder of anthropics/claude-plugins-official, the GitHub repository that holds Anthropic's own plugins for Claude. The plugin has three stated jobs: creating new skills, improving existing skills and measuring skill performance. Its parent folder, `/plugins`, contains the internal plugins that Anthropic develops and maintains.